Checking that a signed-in MCP (Model Context Protocol) server works in Claude Code takes one question that depends on the service behind it. With Sentry connected, you could ask Claude `What Sentry projects do I have access to?` in a session. Then read the output and look at how the tool calls are labeled. Calls to the server carry the name you registered it under, which in this example is `sentry`.